Ten earlier launch review documents, pulled from the company's launch tracker or Drive, form the evidence for a risk calibration table that records which issues really stopped a launch and which ones shipped. Claude is instructed to read every one of the 10, not a sample, and to present the finished table so the user can confirm it. These steps come from `cold-start-interview`, the setup skill of the `product-legal` plugin in anthropics/claude-for-legal, Anthropic's GitHub repository.